Tool use clearing and thinking clearing on the Claude Messages API both happen in real time. These two kinds of edit belong to the beta feature called context editing, which removes selected content from conversation history before the prompt reaches Claude. In terms of data handling, its zero data retention status is eligible, and that status carries a condition: restrictions apply to Covered Models.